Notion appears in Anthropic's April 8, 2026 Claude Managed Agents announcement as a company building on the product. According to Anthropic, Notion lets teams delegate work to Claude directly inside their workspace, a capability that was in private alpha inside Notion Custom Agents at the time. Engineers use it to ship code, while knowledge workers use it to produce websites and presentations. Dozens of tasks can run in parallel while the whole team collaborates on the output.